A market-research tool began as raw HTTP calls to Claude's agent endpoints. It includes a lookup function that inspects each URL path and attaches the matching header. The developer is now moving to the Claude TypeScript SDK and asks whether to port that function.

She can leave it behind. Some beta APIs on the Claude API require an endpoint-specific `anthropic-beta` header on every request: `managed-agents-2026-04-01` for Claude Managed Agents endpoints, `mcp-tunnels-2026-06-22` for MCP tunnels, and `agent-memory-2026-07-22` for memory stores. The SDK's `client.beta` namespace adds the correct one for each endpoint automatically.

The same namespace is `client.Beta` in C# and Go, `client.beta()` in Java and Rust, and `$client->beta` in PHP. Setting these headers by hand is needed only for raw HTTP requests.